# Decision guide: is the Zoom Meeting SDK the right tool for an AI Companion task?

AI Companion is Zoom's in-meeting AI, with features such as Query, Smart Summary and Smart Recording. The Zoom plugin for Claude (anthropics/knowledge-work-plugins) has a meeting-sdk skill whose AI Companion reference sets out what the Zoom Meeting SDK cannot do. The questions below apply those limits to a planned integration.

**Are you building a bot or an AI notetaker?**
Then the Meeting SDK does not fit. The reference says that it has no bot support because it is for human use only, and it directs bot and automated AI processing to RTMS.

**Does the app need the transcript while the meeting is running?**
Choose RTMS, which the reference names for real-time transcript access. The Meeting SDK offers no transcript access.

**Does the app need a summary or transcript once the meeting is over?**
Use the Zoom REST API, which the reference lists as `zoom-rest-api` and recommends for meeting summaries and transcripts after the meeting.

**Should the app switch an AI Companion feature on or off?**
The Meeting SDK cannot do this. Its access to AI Companion is described as read-only, so enabling or disabling a feature through the SDK is not possible.

**Do you want a human participant to see which AI features apply?**
This task suits the Meeting SDK. Its AI Companion controller lets an app check status and available features.

| Need | Route |
|---|---|
| Bot or automated AI processing | RTMS |
| Real-time transcript | RTMS |
| Summary or transcript after the meeting | Zoom REST API |
| Enabling or disabling features | Not possible via the SDK |
| Checking status and features | Meeting SDK |